**Hopping between models to tame a bill**

Every few weeks, the engineer behind a warehouse shift-planning assistant swaps Claude models. One feels too slow and expensive for routine schedules, the next gets swapped out for a different reason, and the cycle repeats.

There is a dial to try before the next swap. Several Claude models support the effort parameter, which trades intelligence for speed and cost. Tuning effort often works better than switching models.

The practice has three parts. First, confirm that the model in use supports effort, since not every Claude model does. Second, start at that model's recommended effort level. Third, adjust the level based on evals, meaning tests of the model's output on the application's own tasks. If the evals show that schedules remain correct at a lower effort level, the engineer gains speed and savings without changing models.